**How to give Claude Tag read-only access to a GitHub repository**

Claude Tag, which people use in Slack to ask Claude questions, can be given read-only access to a GitHub repository. Read-only access lets Claude explain a repository's code while keeping it from making changes. These steps are for an admin.

**Before starting**

Confirm the plan. Read-only GitHub access for Claude Tag is offered on Team and Enterprise plans, and an admin does the setup.

**Steps**

1. Open Organization settings.
2. Go to Claude Tag.
3. Open Claude's access.
4. Choose Read-only for the repository that people should be able to ask about.

Written as one path, the location is Organization settings > Claude Tag > Claude's access.

**What to expect afterward**

People in Slack can now ask Claude how the repository's code works. A support channel or a sales channel is a typical setting, according to the example Anthropic gives. Two actions stay closed to Claude under read-only access: pushing changes and opening pull requests (proposed changes submitted to a repository for review).

**One condition to check**

The block on pushing and on opening pull requests applies only when no other grant allows those actions. If another grant does allow them, Claude can still take them, even though Read-only was chosen for the repository. An admin who wants Claude unable to change the code needs to account for any such grant.